# Reference: citation types on Messages API text blocks

In the Claude Messages API, a text block consists of `type: "text"` and a non-empty `text` string. Besides the optional `cache_control` field, it can hold an optional `citations` array that ties the text to cited material. Each entry includes `cited_text` and is one of five types.

| `type` | Fields that locate the cited text | Has `document_index` and `document_title` |
|---|---|---|
| `char_location` | `start_char_index`, `end_char_index` | Yes |
| `page_location` | `start_page_number` (from 1), `end_page_number` | Yes |
| `content_block_location` | `start_block_index`, `end_block_index` | Yes |
| `web_search_result_location` | `encrypted_index`, `title`, `url` | No |
| `search_result_location` | `search_result_index`, `source`, `title`, `start_block_index`, `end_block_index` | No |

## Reading block ranges

A `content_block_location` citation counts blocks from 0 and stops just before `end_block_index`, which is always the larger number. Citing only the third block gives `start_block_index` 2 and `end_block_index` 3. Citing the first two blocks gives 0 and 2.

## Counting search results

For a `search_result_location` citation, number all `search_result` content blocks in the request from 0, following their order through messages and tool results. Suppose a user message holds two such blocks and a later tool result holds one more: the last has `search_result_index` 2. Documents in the same request don't shift that number, because `document_index` is a separate count. Server-side web search results are left out of it as well.